# Design note: operating a nightly research agent on Managed Agents

This note records operating choices for a nightly agent built on Claude Managed Agents (beta, header `managed-agents-2026-04-01`).

**Spend control.** Every session gets a session budget, a hard cap enforced at public list rates. We write no code that watches usage and halts the session. The platform prices consumption continuously and, when list cost reaches the cap, pauses each thread ahead of its next model request. Budget amounts are in cents: `"500"` means $5.

**Reporting.** A weekly job queries the Usage and Cost Analytics API. It groups by `agent_id` to compare agents, and by `session_id` to compare individual runs.

**Run summaries.** The agent's system prompt contains logging instructions that ask for a summary of the work done and the results found. This gives reviewers a starting point when a run looks wrong.

**Failure triage.** The on-call engineer first reads the session's `session.error` events, which are how a session reports errors. Tool results come next, since a tool failure is a frequent explanation for odd behavior. In the Claude Console's session viewer, the **Tools** tab of the Inspector side panel shows the failures of each tool.

**Data handling.** The platform terms below cover the `/v1/agents`, `/v1/sessions` and `/v1/environments` endpoints.

| Topic | Status |
| --- | --- |
| Zero data retention (ZDR) | Not eligible, except for self-hosted Managed Agents under Legacy ZDR |
| HIPAA | Not eligible, across all Managed Agents sub-features |
| Transcripts | Persist until deleted, because sessions are stateful |

Last night's transcript therefore remains available for morning review unless someone has deleted it.